**Running an agent on a schedule with no host process**

Once `deploy.py` has finished in the Sentry triage quickstart from Anthropic's claude-quickstarts repository, the user's machine has nothing left to run. Sessions launch on their own, on Anthropic infrastructure, according to a cron schedule. That schedule is packaged with four other things: an agent, an environment, a vault and an initial user message. Claude Managed Agents calls this bundle a deployment.